Searching and fetching can follow different rules in one Claude Managed Agents agent. Fetches might avoid `ads.example.com` and bring at most 50000 tokens of text into context, while searches stay on two hosts and use an approximate US location in the Los Angeles time zone. Each set of rules goes in its own entry of the `configs` array in `agent_toolset_20260401`:

```json
{
  "type": "agent_toolset_20260401",
  "default_config": { "permission_policy": { "type": "auto" } },
  "configs": [
    { "type": "web_search", "name": "web_search", "enabled": true,
      "allowed_domains": ["docs.example.com", "arxiv.org"],
      "user_location": { "type": "approximate", "country": "US", "timezone": "America/Los_Angeles" } },
    { "type": "web_fetch", "name": "web_fetch", "enabled": true,
      "blocked_domains": ["ads.example.com"],
      "max_content_tokens": 50000 }
  ]
}
```